# Code Review: Argument Order for Claude Tag Bundle Credentials and Targets

A pull request adds a cleanup script built on beta methods of the Anthropic Python SDK. It fetches and removes one credential and one target from a Claude Tag bundle.

```python
def cleanup(client, bundle_id, credential_id, target_id):
    bundles = client.beta.organization.claude_tag.bundles
    bundles.credentials.retrieve(bundle_id, credential_id)
    bundles.credentials.delete(bundle_id, credential_id)
    bundles.targets.retrieve(bundle_id, target_id)
    bundles.targets.delete(bundle_id, target_id)
```

**Review comment: all four calls are wrong.** The arguments follow the order of the URL, where the bundle comes first, but the SDK signatures do not. A method that acts on a single credential, domain or target takes that item's ID first, and `bundle_id` comes after a bare `*`, as in `retrieve(credential_id, *, bundle_id)`. In Python, that makes `bundle_id` keyword-only, so it cannot be passed by position. Only `create` and `list` on these sub-resources put `bundle_id` first.

```python
def cleanup(client, bundle_id, credential_id, target_id):
    bundles = client.beta.organization.claude_tag.bundles
    bundles.credentials.retrieve(credential_id, bundle_id=bundle_id)
    bundles.credentials.delete(credential_id, bundle_id=bundle_id)
    bundles.targets.retrieve(target_id, bundle_id=bundle_id)
    bundles.targets.delete(target_id, bundle_id=bundle_id)
```

**Review comment: note what each call returns.** The credential calls go to `/v1/organizations/claude_tag/bundles/{bundle_id}/credentials/{credential_id}`. There, `retrieve` is a GET that yields a `BetaClaudeTagBundleCredential`, while `delete` is a DELETE that yields a `BetaClaudeTagDeletedBundleCredential`. The target calls go to `/v1/organizations/claude_tag/bundles/{bundle_id}/targets/{target_id}`, where GET gives a `BetaClaudeTagBundleTarget` and DELETE gives a `BetaClaudeTagDeletedBundleTarget`.

**Review comment: a possible alternative.** If the goal is to change the credential and keep it, use `credentials.update(credential_id, bundle_id=bundle_id, **params)`. It sends POST to the same credential path and returns a `BetaClaudeTagBundleCredential`.